**How outreach-composer presents a sequence**

The outreach-composer skill, part of Anthropic's small-business plugin, writes prospect outreach and follow-up sequences in a business owner's voice. In its approval step, it tells Claude to show the full sequence before anything is queued, following the layout in `reference/output_template.md`. Message one appears in full. The remaining messages appear as subject lines, each with the angle that message takes. The skill's stated reason is that owners want to read the first message closely and skim the shape of the rest.